An IT technician, Ingrid, supports Windows laptops that have no Git Bash and no `pwsh` on PATH, the list of folders searched for programs. She keeps her own `powershell.exe` in a folder early on PATH and wants to know which copy Claude Code picks after an update.

Claude Code 2.1.327 improved start-up time on Windows in this situation by checking PowerShell's standard install locations at once. The change has a consequence for her setup: System32's `powershell.exe` now wins over one earlier on PATH, so her copy loses to the System32 one.

The same release also made the PowerShell tool faster, by up to about half a second per command.